After installing a plugin for AI governance work, a legal operations manager is unsure what to type first and how to tell whether setup is still needed.

In the ai-governance-legal plugin from Anthropic's claude-for-legal repository, setup is handled by the cold-start-interview skill. It is meant to run when the practice profile (the plugin's CLAUDE.md file describing the team's practice) is missing, or when that file still contains `[PLACEHOLDER]` markers. It is also meant to run when the user says "set up ai governance plugin", "onboard me" or "configure ai governance".

The manager can use one of those phrases or invoke the skill directly:

```
/ai-governance-legal:cold-start-interview
```

Since he has just installed the plugin and has no profile yet, his case meets the first condition.